**Why a new self-hosted Managed Agents server shows no traces or metrics**

An empty tracing backend is expected after a fresh install of self-hosted Claude Managed Agents, because recording of traces and metrics starts off. An operator has to enable it and name a destination, and the server sends this telemetry to no other place. For metrics, exposing them on a Prometheus endpoint is also possible. Both enabling the recording and choosing where it is sent are done through the standard OpenTelemetry environment variables.